A connection to megascenes.com and a skill for enhancing photos come together in a single plugin in the Claude marketplace. The link to megascenes.com is handled by the Megascenes Image Enhancer connector, while the skill carries the name image-enhancer. These two parts are what a user gets with Image Enhancer, the plugin for restoring blurry, noisy or old photos held in a MegaScenes library.